**Briefing: The Assembly Philosophy Behind the Initiation Report**

*Subject:* the Task 5 (Report Assembly) reference of the initiating-coverage skill, in the equity-research plugin of Anthropic's anthropics/financial-services repository.

*Principle 1, on layout.* The reference holds that a good equity research report is "text-dense with lots of illustrating images." It targets 60-80% page coverage and wants both text and visuals on every page. Charts are to be spread through the prose instead of gathered in one place, averaging at least one per page, with 25-35+ charts across a 30-50 page report. Tables serve to break up large blocks of text.

*Principle 2, on method.* Claude is told to produce the report with its DOCX and XLSX skills, working on actual files. Manual copy/paste is ruled out, and so is merely describing what should be done. On the Word side, the DOCX skill turns the Task 1 research markdown into Word formatting, places chart images from Task 4, builds tables, handles text formatting, headers, footers and page numbers, and adds hyperlinks. On the spreadsheet side, the XLSX skill takes tables from the Task 2 financial model, reads the valuation tabs from Task 3 and draws historical financials from Task 1.

*Where the content comes from.* Task 1 research supplies 40-50% of the report, converted to Word with charts added. Data from Tasks 2 and 3 supplies 30-40%, as extracted tables with written interpretation. Original writing makes up 10-20% and covers the investment thesis, projection assumptions and scenario analysis.

*Stated reasons for that split.* It avoids rewriting 6-8K words that are already good, maintains quality, directs effort toward quantitative interpretation and the investment thesis, and uses the real files programmatically.